**A readiness check that turned to 503**

Nadia pasted a key from an old password-manager entry while rebuilding her team's self-hosted Agent Proxy for Claude Code. Now the readiness check, run on the proxy's machine as the proxy's account, answers 503:

```bash
curl http://127.0.0.1:8081/readyz
```

An Agent Proxy key that is wrong, expired, or revoked produces this result. Anthropic refuses the key, and `/readyz` answers 503 where a working proxy answers 200.

What Nadia does next depends on one question: could the key have leaked? If so, she follows the procedure for responding to a leaked Agent Proxy key. If not, as with a simple mix-up or an expiry, she replaces the Agent Proxy key and then restarts the proxy.